**Q: My Python code crashes reading `stop_details.resumption` on the final response of a Resumable Messages turn. Is that an API bug?**

It's expected. With Resumable Messages (a beta on the Claude API, header `resumption-2026-10-08`), a paused turn returns a resumption token in `stop_details.resumption`. At a stop such as `end_turn` or `tool_use`, `stop_details` has no `resumption` field at all, so code must not assume that it exists. Resume only while the type is `available`. Once no `available` token is present, stop resuming and let `stop_reason` decide the next step. With the Python SDK, where `response` is the final message of the stream:

```python
resumption = None
if details := response.stop_details:
    match details.type:
        case "max_tokens" | "server_timeout" | "pause_turn":
            resumption = details.resumption

if not (resumption and resumption.type == "available"):
    print(response.stop_reason)  # stop resuming, then branch on this value
```